**How do I restrict Claude Code to Anthropic's own plugin marketplace and nothing third-party?**

Make the official marketplace's repository, `anthropics/claude-plugins-official`, the single entry in `strictKnownMarketplaces` in your `managed-settings.json`:

```json
{
  "strictKnownMarketplaces": [
    { "source": "github", "repo": "anthropics/claude-plugins-official" }
  ]
}
```

`strictKnownMarketplaces` is the allowlist of marketplace sources that users in your organization can add and install plugins from, and it's a managed-settings key only. With this one entry, the official Anthropic marketplace is allowed and no other marketplace is. An empty array isn't a substitute, because it's a complete lockdown that blocks the official marketplace along with every other source.